`scripts/download_cli.py` in the claude-agent-sdk-python repository shells out to the following command, or to its PowerShell equivalent:

```bash
curl https://claude.ai/install.sh | bash
```

Running the script for real overwrites the `claude` binary on the developer's machine. For that reason the repository's verify skill, its guide to testing the build scripts, says not to run `bash install.sh`, and not to invoke `download_cli.py` with `latest` or `stable`, in any case variant, against the real network.